**What the Admin API for project tags can do**

The Admin API for project tags, released in beta on December 10, 2026, manages the labels that a Claude Enterprise organization uses to classify its usage and cost. It offered three operations that your own systems can run: listing tag keys, adding values to a tag key's list, and setting tags on claude.ai projects. A companion beta arrived that day in the Usage and Cost Analytics API, which began breaking down usage and cost by claude.ai project and by project tag for Claude Enterprise organizations with access to project tags.